# Pre-mortem: four ways accepting Claude's end-customer ZDR terms could surprise us

Assume our admin accepted the Platform Zero Data Retention terms in Anthropic's Verification Portal so that we could offer zero data retention (ZDR) to our own customers ("end customers"), and the result was not what we intended. These are the plausible causes.

**1. ZDR came on in workspaces we hadn't sorted.** If we have Legacy ZDR, the acceptance is the switch. It turns on access with ZDR to the models our terms cover, in every workspace without 30-day retention in the organizations that serve our end customers. Prevention: read the "Separate eligible traffic" guidance before anyone accepts.

**2. An entire Google Cloud project received ZDR.** On Claude Models on Google Cloud (Google managed), accepting can also give ZDR to a whole linked project. Prevention: consult "Keep ZDR off a Google Cloud project" first.

**3. One organization was left uncovered.** When organizations are linked in the portal, an admin accepts once, in an organization on the Claude API. That reaches each linked organization set to **Customer use**, with HIPAA-ready organizations as the exception. Prevention: compare the list of linked organizations against both conditions instead of assuming that all of them are covered.

**4. We linked organizations and regretted it.** A company can't undo a link by itself. Linking was also optional, since unlinked organizations can stay separate if the terms are accepted in each one. Prevention: make the keep-separate decision explicitly. If we choose to link, we check for reasons to wait, link at https://portal.anthropic.com/linked-accounts, and then accept a single time.